Issue endpoints in the Canopy build plan's route map (`shared/src/endpoints.ts`, from the archived repository anthropics/riv2025-long-horizon-coding-agent-demo) use two path shapes. `createIssue` and `listIssues` are nested under the project at `/projects/:id/issues`, and the list takes `PaginationSchema` as its query. `getIssue`, `updateIssue` and `deleteIssue` address a single issue directly at `/issues/:id` with GET, PUT and DELETE.

```typescript
createIssue: { method: 'POST', path: '/projects/:id/issues', body: CreateIssueSchema, response: IssueSchema },
listIssues: { method: 'GET', path: '/projects/:id/issues', query: PaginationSchema, response: z.array(IssueSchema) },
getIssue: { method: 'GET', path: '/issues/:id', response: IssueSchema },
updateIssue: { method: 'PUT', path: '/issues/:id', body: UpdateIssueSchema, response: IssueSchema },
deleteIssue: { method: 'DELETE', path: '/issues/:id', response: z.object({ success: z.boolean() }) },
```